**Project name and description in Claude**

The name and description fields appear when you create a project in Claude with "+ New Project." Claude does not have access to either of them. A description such as "Write in a formal tone" therefore won't reach Claude during the project's chats. Guidance on how Claude should behave and respond belongs under "Set project instructions," and reference material belongs in the project knowledge base.